Where does the setting go? That is the question facing a developer at a craft brewery, whose batch-planning agent has built-in file tools, a supplier's MCP server and one tool the brewery's own app executes. She wants the server to judge calls instead of the head brewer.

In Claude Managed Agents, `"permission_policy": {"type": "auto"}` turns on server-side evaluation, and it is accepted in three places: a toolset's `default_config` (the whole toolset), a `configs` entry (one tool) and a custom tool. Both `agent_toolset_20260401` and `mcp_toolset` take it, and neither defaults to it.

```json
{
  "type": "agent_toolset_20260401",
  "configs": [
    { "name": "write", "permission_policy": { "type": "auto" } },
    { "name": "web_fetch", "enabled": false },
    { "name": "web_search", "enabled": false }
  ]
}
```

This example applies `auto` to `write` alone. The supplier's server needs more thought: on an `mcp_toolset`, `auto` lets calls to that third-party service run with nobody reviewing them, whereas its default is `always_ask`.